**Q: We're about to sign our company up for the Claude Team plan. I assumed that once staff start typing into Claude, Anthropic becomes the party in control of that data, since it's their product. Is that right?**

It's the other way around. When a commercial customer creates a Claude for Work account, meaning a Team or Enterprise plan, Anthropic's Commercial Terms of Service make that customer the "Controller" of the data submitted by its Users. Your company would hold that role for what your staff submit. In practice, the Controller decides who can be a member of the team, instructs Anthropic on how submitted data can be used, and may access and export it. Anthropic's role is Processor, acting on your company's behalf.